A media company runs a subtitle-editing agent on Kubernetes. After a configuration change the new pods fail to come up, but traffic still flows through the old ones, so the on-call developer considers leaving the problem until Monday.

With self-hosted Claude Managed Agents, that calm is temporary. If the new servers can't start, the old ones keep the old settings only until they restart, so a failure should be fixed right away.

The sequence after the `helm upgrade` that carries a settings change is to restart the servers and then check the result:

```bash
kubectl -n cma-server rollout restart deployment -l anthropic.com/role=server
kubectl -n cma-server rollout status deployment -l anthropic.com/role=server --timeout=5m
```

The first command restarts the server deployment in the `cma-server` namespace. The second, with its `5m` timeout, shows whether the rollout succeeded. Since it reports a failure here, she corrects the setting now.